**Q: I'm new to support ops and trying out Anthropic's customer-support plugin. What counts as the most severe kind of ticket, and how fast is it supposed to be handled?**

The top level in the plugin's ticket-triage skill is P1, labeled Critical. It covers a production system being down, data loss or corruption, a security breach, or all or most users being affected. Signs of a P1 are that the customer cannot use the product at all, data is being lost, corrupted or exposed, a security incident is in progress, or the issue is worsening or expanding in scope.

For timing, the skill sets an SLA (service-level agreement) expectation: respond within 1 hour, work continuously until the issue is resolved or mitigated, and send updates every 1-2 hours.